**Q: I want to change a setting such as max tokens partway through a conversation on the Claude SDK's message thread helper. Is that a one-turn override, and does it hit the API?**

Neither. An update sends nothing, and it applies to every later turn. On the helper for message threads (the Claude API beta `message-threads-2026-08-12`, which stores the conversation on the server), call `thread.update(...)`. Some languages use a different form:

- C#: `thread.Update(p => p with { ... })`
- Go: assign the field directly, as in `thread.Params.MaxTokens = ...`
- Java: `thread.update(b -> ...)`
- PHP: `$thread->update([...])`

Not every field is free to change. After the thread has a response, the helper refuses a turn that changes `system` or `tools`, and the API rejects a change to any fixed field.